**Q: My understanding is that an environment's network rules only affect the sandbox, and that `web_search` and `web_fetch` ignore them. Correct for Claude Managed Agents?**

Not under `limited` networking. In that mode the environment restricts the web tools to the hosts in `allowed_hosts`, so any site that `web_search` or `web_fetch` must reach has to be listed there. If `allowed_hosts` lists no hosts at all, those tools return no page and no search result, even though they are enabled on the agent.

Suppose the agent reads release notes from two vendor sites. Enable `web_fetch` in the toolset and add both hosts to the environment's `allowed_hosts`. Adding a host there also opens it to the sandbox. Among the networking choices, `limited` is the only one that restricts the web tools.